Legacy Zero Data Retention (ZDR), when a company has it alongside a Business Associate Agreement (BAA) with Anthropic, changes how that company adopts Enterprise Frontier Safeguards (EFS). It uses EFS in a new organization and not in the current one. It also shouldn't confirm that the current organization is free of protected health information (PHI). That warning covers both channels, the Verification Portal and the account team. Offering EFS to Claude customers is in beta.